`execution_time_exceeded` is the error code that the Claude API returns when a whole code execution tool call runs past the maximum execution time. It is separate from the 90-second limit on each Python cell in programmatic tool calling, where sandbox code calls the request's other tools. A cell that exceeds that limit produces a normal code execution result, with a non-zero `return_code` and a `detection_timeout` status message in its output.